**First week with the Zoom Revenue Accelerator API here. How do I put people on a team, see who's on it, and take someone off again?**

Team membership is handled at `/zra/team/{teamId}/team_members`, where `{teamId}` is the ID of the team you are working on. To put people on the team, send POST, which is the operation `AssignTeamMembers`. A GET request, `ListTeamMembers`, shows who the members are. DELETE unassigns members through `UnassignTeamMembers`.

These three operations appear in the Teams tag of the Revenue Accelerator reference in the Zoom plugin of anthropics/knowledge-work-plugins, on the base URL `https://api.zoom.us/v2`. Managers are separate from members and have their own path, `/zra/team/{teamId}/team_managers`, with the same three methods.